**Q: Our CI job runs Claude Code with nobody watching. How do I let it run the tests and reject anything else that would need a human's OK?**

Use the `dontAsk` permission mode and pre-approve the tools the job needs with `--allowedTools`:

```bash
claude -p "run the test suite" --permission-mode dontAsk --allowedTools "Bash(npm test)" "Read"
```

Here `npm test` and the `Read` tool are approved in advance. In `dontAsk` mode, file reads inside your working directories and pre-approved tools run, and calls that would otherwise prompt are denied, although a mod you installed can still approve some of them. You need no isolation beyond what your CI runner already provides. One exception matters if you put the mode in configuration: Claude Code cloud sessions ignore `dontAsk` when it comes from a settings file.